A comparison table from Claude puts all proposed contract changes into one view. After Claude has redlined an agreement, the user can ask for it like this:

```
Create a comparison table showing their original terms, our requested changes, and business impact for each item. Organize by priority so I know what to push hardest on and where we can be flexible.
```

Each item then shows the original term, the requested change, and its business impact, with the items ordered by priority.